A developer sells a usage-reporting tool that reads customers' session transcripts through Anthropic's Compliance API. Two bug reports arrive. One customer sees no record of some desktop sessions, and another finds nothing older than about a month.

Both symptoms can be expected behavior for local sessions, which are sessions running on users' own machines.

The Compliance API does not capture a local session for which zero data retention (ZDR) is in effect, so there is no transcript to fetch.

For an organization with HIPAA readiness enabled, one of Anthropic's data handling arrangements, the Compliance API captures Cowork and Claude Code local sessions only. It stores those transcripts for 30 days, rather than the 6-year default for local session transcripts.

Before debugging, the developer should ask each customer whether ZDR applies to its sessions and whether HIPAA readiness is enabled.